Users of a bookmark-organizer app paste in links, and Claude opens each one to write a short description. The browser runs in a container on a cloud VM, next to internal services, and the developer wants a page to have no route to them.

The app uses the browser toolset, a beta class in the Claude Platform Python and TypeScript SDKs. The control that fits is an egress policy on the browser's container, meaning outbound rules the network enforces. It belongs to the deployment, and the SDK doesn't apply it.

Block link-local and private address ranges, and do it for IPv6 as well as IPv4. The cloud metadata address, `169.254.169.254`, falls within what gets blocked. Permit DNS traffic to the container's resolver and nowhere else. Loopback is a separate matter, since rules enforced outside the container can't see it.